**How to investigate a silent deploy webhook, following the On-Call Kit**

These steps come from the deploy-rollout triage reference in Anthropic's On-Call Kit (anthropics/oncall-kit), whose incidents are fictional examples. They apply when a sender, A, seems to have stopped talking to a receiver, B, through webhooks, notifications or callbacks.

1. **Open the receiver's access log.** Filter it to the sender's path and read it before forming theories about A. An empty log and a log full of errors are two different incidents. The most common finding, according to the reference, is a 403 whose identity surprised everyone.

2. **On a 403, find out who actually arrived.** If the call "has the right permissions" but the caller authenticates through a proxy or impersonation hop, the receiver usually sees the last hop's identity instead of the originator's. Pull the receiver's auth log, read the identity recorded there, and fix the grant for that principal, scoped to the one path it needs.

3. **Audit the earlier tests.** A deploy may have "succeeded" with no downstream notification while past "end-to-end" tests all passed. If each of those tests injected its payload downstream of the sender, the sender was never exercised. Regard the pipeline as unverified and test from the true entry point before trusting any component.

4. **Question impossible evidence.** Suppose a lookup reports that "the merged fix isn't in the file". If that answer came through a cache, a contents API or a search tool, suspect the instrument before the system. Caches serve stale reads, and some search tools silently skip files that they mis-detect as binary. Pin the read to a commit SHA and repeat the search with detection quirks ruled out.